**Comparison: two code quality guardrails around Claude Code**

One session at Code w/ Claude 2026 sets out a pair of guardrails, or measures that protect the quality of code, for work done with Claude Code. The session is called "Measure twice, cut once: Closing the gap between AI intent and execution." The two guardrails differ in when they apply and in what they act on.

| | Upfront guardrail | Downstream guardrail |
|---|---|---|
| Position | Early, at the input stage | Later in the process |
| Method | Improving the input fed to Claude Code | Core code reviews |
| Acts on | What Claude Code is given | The code under review |
| Purpose | Code quality | Code quality |

According to the session's description, the upfront guardrail works on what goes into Claude Code, while the downstream guardrail is a review of code. Both appear in the description together, so the approach it presents includes better input and code review alike.

The rest of the session's stated scope relates to the upfront side of the table. It covers agent orchestration (coordinating the work of AI agents) along with collaborative planning carried out across a whole team, and it describes that planning as feeding into Claude Code. A reader sorting the session's topics by stage would therefore put team-wide planning and improved input before Claude Code's work, and core code reviews after it.